**The onboarding sequence for an EFS end customer (Amazon Bedrock)**

Onboarding for Enterprise Frontier Safeguards (EFS) is a per-customer procedure that a platform serving Claude through Amazon Bedrock runs again for each end customer who uses EFS. It starts once that customer's S3 bucket and KMS key have been chosen or set up. The opening steps come in this order:

1. Check that the end customer is eligible.
2. Create their user profile with an attestation of eligibility.
3. Create their Bedrock project.
4. Link the project to the profile.

Saving the bucket and key on the project and turning on EFS for it follow.